Priya maintains an internal tool for a logistics firm and has built an agent on Claude that carries out multi-step chores. It sometimes announces that a job is finished when an earlier step silently went wrong, and she can't see why it didn't notice.

The missing piece is environment inspection: letting Claude observe the environment around it so that it understands the results of its actions. Without that view, Claude operates blindly. It issues an action and has no built-in knowledge of what changed. For this reason, environment inspection is crucial for building effective AI agents.

Priya can give the agent ways to look at outcomes. Screenshots show Claude an interface after a click, reading a file shows what it contains before an edit, and instructions in the system prompt can tell Claude which results to check.